**Q: I'm pretty new to Claude Code, and a colleague of mine is already trying to expand our use of MCP. Which of us is the Sentry webinar meant for?**

Both of you fall within its stated audience. "Building with MCP and Claude Code: Sentry's 0 to 1 Story," an on-demand webinar on claude.com, addresses people who are just getting started with Claude Code as well as those looking to scale their implementation of Model Context Protocol (MCP). Your colleague may care most about the Q&A portion, in which a customer practitioner and Anthropic's Applied AI team take questions about scaling agentic AI in an organization.